Windows Error Reporting can make its own dump of the memory of Claude Desktop on third-party (3P) when the app stops responding or crashes. That dump can hold conversation text or a credential. On a device where Windows sends optional diagnostic data, Windows can upload the dump to Microsoft. Turning off Claude Desktop's telemetry doesn't prevent this upload.